`messages` can end with more than one turn-scoped system message, meaning a `role: "system"` entry with `clear_at: "next_user_message"`. Every one located after the last user message renders (its text reaches the model), in array order. The Claude Messages API feature is in beta and requires the `mid-conversation-system-clear-at-2026-08-21` header. Below, a standing reminder comes first and a notice second.

```json
[
  {
    "role": "system",
    "clear_at": "next_user_message",
    "content": "Request independent reads in one turn."
  },
  {
    "role": "system",
    "clear_at": "next_user_message",
    "content": "The shell exited with status 137."
  }
]
```